A museum's communications officer has just installed Anthropic's Marketing plugin and wants help promoting a spring exhibition. He isn't sure whether he has to memorize a command or can simply describe what he needs.

Either route works for the plugin's campaign-plan skill. The skill is triggered when the user runs `/campaign-plan`, and also when the user asks to plan, design, or build a marketing campaign. The command's argument hint is `<campaign objective or product>`, which signals what to type after it. He could enter:

```
/campaign-plan increase awareness of the spring exhibition
```

He could also write, in ordinary words, that he wants to design a marketing campaign for the exhibition. Both start the same skill, which produces a campaign brief covering objectives, audience, messaging, channel strategy, content calendar, and success metrics.